To learn why a board-game rules assistant seems to miss its prompt cache, a developer has been saving every request to disk and comparing them by eye. Cache diagnostics are the built-in aid for investigating prompt caching. On the first-party Claude API they are generally available: a request opts in with the `diagnostics` object, and no beta header is needed.

Elsewhere the picture differs. Amazon Bedrock and Vertex AI don't support cache diagnostics, even though prompt caching itself works on both. On Claude Platform on AWS and Microsoft Foundry, support is unconfirmed, meaning not verified either way. If the rules assistant is deployed on one of those two, the developer should test the `diagnostics` object there before the application depends on it.